**Q: I skimmed the auth example in Anthropic's guide "Scaling agentic coding across your organization" and came away thinking every token lasts an hour. Did I get that right?**

Not for all of them. The sample `AuthSystem` class issues three kinds of JWT (JSON Web Token). Access tokens, with type `access`, expire after 1 hour by default. Refresh tokens, with type `refresh`, expire after 30 days by default. Password reset tokens, with type `reset`, expire after 1 hour.

The first two lifetimes come from the constructor arguments `access_token_expire_hours` and `refresh_token_expire_days`, while the reset lifetime is fixed as `timedelta(hours=1)`. Each payload holds `user_id`, `type`, `exp` and `iat`, and all three kinds are encoded the same way:

```python
jwt.encode(payload, self.secret_key, algorithm='HS256')
```